# Design note: running under administrator policy with the Claude Agent SDK for TypeScript

**Context.** Our host app runs Claude Code through the TypeScript SDK on machines where an administrator may have managed settings in place. This note records four SDK changes that shape how the app behaves under that policy.

**Refused starts.** The managed setting `disableSideloadFlags` can refuse a start because of a flag or launch option. Version 0.3.331 gave that case its own `startup_failure_reason` value, `sideload_flags_disabled`. We match on it and tell the user that policy refused the launch. It stays separate from the values added in 0.3.334: `resume_target_not_found` for a `--resume` with no conversation to load, and `consumer_terms_review_in_terminal` and `consumer_terms_accept_on_web` for updated Consumer Terms that await an answer.

**File rewind.** Version 0.3.331 made `rewindFiles()` refuse under a managed `fileCheckpointingEnabled: false`. Our undo button must therefore handle a refusal. That release also fixed `rewindFiles()` deleting files after a restore had failed, so 0.3.331 is our minimum for the feature.

**Host-supplied policy.** A host can pass its own `managedSettings`. Version 0.3.328 added support there for the policy plugin's `allowManagedModsOnly` option. An administrator's managed settings still win, so we don't treat our value as final.

**Windows registry policy.** While no registry policy is set, `resolveSettings()` on Windows re-reads it periodically. Version 0.3.328 lengthened that interval from 30 minutes to 6 hours. Our tests for newly applied policy no longer assume the half-hour interval.